The Claude API and Claude Platform on AWS support the agent toolset of Claude Managed Agents on identical terms. The toolset is the set of built-in tools, including `read`, `write` and `bash`, that Claude can use autonomously in a session. On each of the two platforms, the API that carries it is Managed Agents, the status is beta, and the model coverage is all models.